To authenticate a request for a project's collaborators in the Claude Compliance API, Anthropic's example sends the key from the environment variable `ANTHROPIC_COMPLIANCE_API_KEY` as a bearer token, in the header `Authorization: Bearer $ANTHROPIC_COMPLIANCE_API_KEY`. The List project collaborators endpoint also takes a version string, `2026-10-21` in that example, through the `anthropic-version` header. One further header is marked optional for the endpoint: `x-api-key`.